# Configuration review: a draft for Claude Desktop v1.44121.1 in a third-party deployment

An administrator drafted settings for a third-party (3P) deployment of Claude Desktop v1.44121.1 (2026-09-02). The table summarizes the draft, and the reviewer's comments follow.

| Key | Draft |
|---|---|
| `egressProxyUrl` | set |
| `egressProxyPacUrl` | set |
| `inferenceStreamIdleTimeoutSec` | 120 |
| `inferenceModelPricingMultiplier` | set |
| `inferenceModelPricingEnabled` | unset |
| `claudeAiImport.automatic3pImport` | `true` |
| `deploymentOrganizationUuid` | unset |
| `otlpDesktopLogLevel` | `info` |

**Proxy keys.** These were added to replace the operating system's proxy settings for app and agent traffic. With both present, the PAC (proxy auto-config) file wins. Deliver them through device management or the local configuration file, the only places they are read from.

**Timeout.** 120 is outside the range of 300 to 1800 seconds, and the default is 300. The value is the extra wait for model output while a stream sends only keep-alive pings. Keep the key only if the deployment uses the gateway provider.

**Cost estimate.** A breaking change made the Usage page estimate require `inferenceModelPricingEnabled`. The multiplier, like `inferenceModelPricing`, no longer turns the estimate on and only refines it while it is on.

**Import.** The beta key also needs `deploymentOrganizationUuid`. Once that is set, sessions stored before an organization ID existed are copied to the organization's session store, once per device, regardless of `claudeAiImport.enabled`.

**Telemetry.** At `info` or lower, the OpenTelemetry export sends `desktop_session_title_set` for Cowork and Code sessions, with the Claude Code session ID to join on. The title text appears only when `otlpContentCapture` includes `userPrompts`, which the draft omits.